A review console for an architecture firm needs two features: a Previous button for paging through claude.ai chats, and a dropdown that narrows the list to one project. The developer built the screen on a query spanning the whole organization.

That form of the Compliance API's List chats endpoint (`GET /v1/compliance/apps/chats`, Claude Enterprise only) supports neither. Organization-wide queries, which omit `user_ids[]`, have no backward pagination with `before_id` and no `project_ids[]` filter.

Both exist only in the user-filtered form. When a request passes 1–10 `user_ids[]` values, obtained from List organization users, it can page with `after_id` and `before_id` and can filter by `project_ids[]`. The console should therefore have reviewers pick users first. Those results always sort by `created_at`. The organization-wide listing moves forward only, by passing `last_id` as `after_id`.